**Q: I'm new to administering Claude Desktop. If Claude Code on someone's machine is missing part of our policy, is that logged locally anywhere?**

Yes, in two places. When Claude Desktop 5.1231.0 or later finds that the device's Claude Code managed settings replace your policy and lack one of its limits, it writes a warning to `main.log` in the logs directory and to the diagnostic report. The warning names three things: the session types that are affected, the limits that are missing, and the fix. It is especially useful for sessions in the Claude tab, since those show no message to the user, unlike Code sessions. Sessions over SSH and Code sessions in WSL have their own checks.